**Briefing: the Horizon3 NodeZero plugin for Claude**

*What it is.* Horizon3 NodeZero is a plugin in the Claude marketplace, found at claude.com/marketplace/plugins/horizon3-nodezero. Its tagline reads "Run NodeZero pentests, analyze exploits & verify fixes." A pentest, short for penetration test, is a security test that looks for weaknesses in systems by attempting to exploit them. A user installs the plugin through the "Add to Claude" button on its marketplace page.

*What it lets a user do.* The plugin supports three activities:

1. Launching NodeZero autonomous pentests.
2. Searching and analyzing the results of previous pentests.
3. Verifying remediations, meaning the fixes applied to weaknesses that a pentest found.

These activities cover both new and past testing. A user can start a fresh assessment, look back through results that already exist, or check whether a fix worked.

*How the listing positions it.* The marketplace listing says that the plugin can rapidly launch assessments and ingest results in order to "fuel agentic verification workflows," that is, workflows in which an AI agent carries out the steps of checking. The listing presents this as a way of making NodeZero a native part of a user's AI workflows. It names three steps that happen there "without switching tools": launching tests, analyzing findings and confirming remediation. Those steps line up with the three parts of the tagline, which are running pentests, analyzing exploits and verifying fixes.